**Defining SSH connections through Claude Desktop configuration**

An administrator describes SSH connections for Claude Desktop as an array of objects. Every object carries an `id`, a `name`, the host in `sshHost`, the port in `sshPort` and the identity file in `sshIdentityFile`. Only the port is an integer, and the rest are strings.

```json
{
  "codeSurface": {
    "sshConfigs": [
      {
        "id": "build",
        "name": "Build server",
        "sshHost": "build.example.com",
        "sshPort": 22,
        "sshIdentityFile": "<string>"
      }
    ]
  }
}
```

The array lives under `codeSurface`, and its MDM (device management) key is `sshConfigs`. It was marked Beta when v4.23118.0 added it to the configuration reference on 2026-11-05, though older versions read it already.